**Quick way to check that one code path really delivers the Claude user profile ID?**

*There's a gateway in the middle and I don't trust it.*

Send a pair of otherwise identical requests through that path. Give the first a malformed ID:

```text
anthropic-user-profile-id: not-a-profile
```

Give the second a real `uprof_` ID from one of your end customers' user profiles. The Claude API rejects malformed IDs, so a `400` on the first request plus success on the second means the API reads the ID on that path. If the malformed request succeeds, the API isn't reading the ID there. Repeat the test for each code path.